Guests at a wedding venue can be looked up by email or by table number, so the seating tool's schema opens with `anyOf` and two alternatives. The venue's developer wants to declare it as a custom tool (a tool run by their own code) on a Claude Managed Agents (beta) agent.

A custom tool's `input_schema` takes the JSON Schema keywords that MCP (Model Context Protocol) servers commonly emit, including `title` and `additionalProperties`. It rejects `oneOf`, `anyOf` and `allOf` at the top level. Reference keywords such as `$ref` are rejected wherever they appear, at any depth.

A single object with two optional properties avoids the top-level `anyOf`:

```json
{
  "type": "object",
  "title": "FindGuest",
  "properties": {
    "email": { "type": "string", "description": "Give this or table" },
    "table": { "type": "string", "description": "Give this or email" }
  },
  "additionalProperties": false
}
```

Any definition that was referenced through `$ref` has to be written out in place.